Before the production meeting, an operations director wants one place that shows what got better and what got worse since last week, with the old and new numbers side by side.

In Anthropic's Claude for Manufacturing plugin, the `daily-production-report` skill has a week-over-week movers section for this. It surfaces the biggest improvements and deteriorations against earlier production days, and Claude is told to compare all four metrics: output against plan, OEE by component (availability, performance and quality), downtime minutes and scrap dollars. Each mover names the metric, last week's value, this week's value and the change.

One condition removes the section entirely. With no earlier day to compare against, the skill tells Claude to skip the movers rather than show an empty comparison, so a report built on a single day's data has no movers section at all.